**Q: We'd been working with Claude Tag in a long thread all week, then yesterday we shared the channel with our agency through Slack Connect. Now Claude refuses to pick the thread back up, even though it's turned on for Connect channels. Can I get it going again?**

Not in that thread. Claude Tag doesn't continue a thread it was already working in before the channel became a Slack Connect channel, meaning one shared with another company. Mentioning `@Claude` there gets this notice: "This channel is now shared with another organization through Slack Connect, so this thread's earlier session can't continue here."

Start a new thread in the same channel and mention `@Claude` there. A fresh thread works, provided Claude is turned on in that Slack Connect channel.